Carlos sits beside his refactoring agent all day and approves requests in a small window that his app shows. Now and then an action is refused outright because the automatic safety review wasn't available, and he would rather be asked.

His app uses the Claude Agent SDK for TypeScript in auto mode, the permission mode that runs a safety check on actions. Release 0.3.339 added the `askWhenAutoModeCannotCheck` option. Where auto mode's safety check isn't available, the option sends actions to `canUseTool`, the app's permission callback, instead of refusing them.

The option should be set only if a person answers `canUseTool`. Carlos qualifies, since he reviews each request himself. His overnight batch job, whose callback is answered by code alone, should leave `askWhenAutoModeCannotCheck` unset.